**Q: If I tell Claude Code to remember "always push after you commit", it'll do that later without checking with me every time, right?**

Right, as of Claude Code 2.1.345. That release changed auto memory so that Claude can again act on a go-ahead that you asked it to remember, without asking each time. Your example is the one that the changelog itself gives: "always push after you commit".

Version 2.1.345 also restored a behavior in computer use on macOS. When you type a new prompt, Claude can again use the apps that you allowed in the last 24 hours.